**Q: I administer a mixed fleet of Macs and Windows PCs. Can I deliver Claude Code's managed settings through each operating system's own configuration mechanism?**

Yes, on both platforms. Claude Code 2.1.51, released February 24, 2026, made it possible to set managed settings in two OS-native ways:

- On macOS, through a plist.
- On Windows, through the Windows Registry.

For your fleet, that means the Macs can receive their managed settings via plist and the PCs via the Registry. The capability arrived in 2.1.51, so machines with an earlier build predate it, and running `claude --version` on a machine tells you which version it has installed. The change named macOS and Windows as the two platforms.